**Missing text after enabling Resumable Messages on the Claude API**

*We've long handled `max_tokens` cutoffs by collecting Claude's text and sending "Please continue from where you left off." Since turning on Resumable Messages, the stitched output has gaps. Shouldn't that trick work everywhere?*

It isn't safe on those requests. Resumable Messages is a beta feature of the Messages API in which one turn can span several requests. When a request enables it, the response's `content` leaves out the incomplete block. Your code collects text from `content`, so it never sees the part that was cut off, and the accumulated answer can lose text. For requests with the feature enabled, follow the Resumable Messages procedure for resuming a turn in place of the accumulate-and-continue pattern.